`/code-review` is the review skill in Matt Pocock's Skills, a plugin of 21 composable agent skills in the Claude marketplace.

```
/code-review
```

It performs what the plugin's listing calls a dual-axis code review. One axis is standards and the other is spec compliance, so the code is checked on both counts in the review.